Remove Plugin Installation Setting in the Claude API has a rate limit of 60 requests per minute per organization. The allowance is not reserved for this endpoint alone. It is shared by all Plugins API requests that create, change, or delete something, so other Plugins API writes from the same organization count against the same 60. The Plugins API is available to Claude Enterprise organizations only.